The no-match verdict is the answer an Inference hooks AI security server gives when a tool call fits none of its rules. Inference hooks, available only to Claude Enterprise organizations, send Claude's tool calls to that server for an allow or deny decision, and tool names the server has never seen should be expected. Pick this verdict deliberately. Alongside it, write each deny rule so that one matching value is sufficient: a rule requiring several matches lets a call through whenever one of those values differs or is missing.